**Which machine's CA does a Docker Compose MCP tunnel use?**

When several Docker Compose hosts serve one Claude Enterprise MCP tunnel, the later ones rely on a server certificate and certificate authority (CA) that belong to another machine. Running setup or scheduling renewal on those later hosts is not part of adding them and must be left out. The machine they depend on is whichever was set up earliest, known as the first host. It ran the setup component, except where you supply your own server certificate.